The timing is up to you when copying conversations and projects from Claude for Government Web (the web app) into Claude Desktop, because you are the one who launches the process. Once you're ready, go to **Settings** in Claude Desktop, pick the **Import & export** page, and click **Import…** to bring up the import dialog.